**Q: How do I run the anthropics/commerce-agents shopping agent on Google Cloud's Vertex AI?**

Install the Vertex extra with `pip install "anthropic[vertex]"`, authenticate with Application Default Credentials, and pass `AsyncAnthropicVertex` as the `client` of `ShoppingAgent`. The repository's deployment guide uses `region="global"` and overrides `memory_model`, since Vertex writes dated snapshots with `@`: the id there is `claude-haiku-4-5@20251001`. The shopping `model` default, `claude-sonnet-5-5`, is the same on Vertex.

```python
from pathlib import Path

from anthropic import AsyncAnthropicVertex
from shopping_agent import ShoppingAgentConfig
from shopping_agent_runtime import ShoppingAgent

common = dict(backend=your_backend, skills_dir=Path("shopping-agent/skills"))

agent = ShoppingAgent(
    **common,
    config=ShoppingAgentConfig(memory_model="claude-haiku-4-5@20251001"),
    client=AsyncAnthropicVertex(project_id="your-project", region="global"),
)
```